Halima runs deployments for a travel agency. Her Zoom Cobrowse SDK integration works with its two credentials, but the paperwork from the account setup mentions a specific address for her organization's tenant, and she wonders where in the configuration it goes.

It goes in `COBROWSE_BASE_URL`. The Zoom plugin's Cobrowse SDK environment variables reference (in `anthropics/knowledge-work-plugins`) lists it as an optional `.env` key that overrides the SDK endpoint for a region or a tenant. Unlike `ZOOM_SDK_KEY` and `ZOOM_SDK_SECRET`, which come from App Credentials in the Zoom Marketplace, its value is taken from the Cobrowse SDK documentation or from the tenant provisioning details. Halima copies the address from her provisioning details into the file:

```bash
COBROWSE_BASE_URL=
```

A team with no regional or tenant endpoint to point at can leave the key out.